**Where's the answer in a code execution response?**

First time using code execution on the Messages API. I looked at the start of the response content expecting Claude's conclusion about my CSV files and found commands there. Am I reading the wrong place?

**Answer:** You're reading too early in the response. Code execution lets Claude run Python in a container on Anthropic's side and answer from what the code prints. In the response, the answer comes after the commands that Claude ran, so read past those commands to find it. If the response has a `stop_reason` of `pause_turn`, the API paused a long-running turn. In that case, send the content back as an assistant message with the same tools, and Claude continues.